**Q: A teammate told me `trajectory/scores.tsv` comes only from the full hill-climb viewer, so my script that reads it will break on a box that only has the lite builder. True?**

That's mistaken. The claude-api skill has two report builders for the `/claude-api hillclimb` eval loop, and each of them writes `trajectory/scores.tsv`. The full viewer is `build-report.mjs`; the fallback used when it isn't on disk is `build-report-lite.mjs`.

They differ in the report they render. The full viewer has trend charts, transcript comparison and per-round diffs, while the lite one has a summary table and per-case rows with trace links. The TSV is common to both, so your script finds it after either build. Run the builder only once the round's eval runner has exited.